New hires at Yusuf's company run an internal tool, `acme-dev create`, in a terminal, copy the hostname it prints, and type it into Claude Desktop by hand. Typos are common.

An `sshHostCommands` entry replaces that routine. When a user selects the entry's item, Claude Desktop runs the command on the user's computer, saves an SSH connection to the host that the command prints, and connects. Yusuf tries it first in his own `~/.claude/settings.json` on macOS:

```json
{
  "sshHostCommands": [
    { "id": "devbox", "name": "Dev box", "command": "acme-dev create" }
  ]
}
```

The item needs the version and account that the settings reference lists, and it is hidden while local sessions are off.

Desktop doesn't stop or delete machines. Each one keeps running, and can keep costing money, until someone deletes it with the tool. A machine also remains if the command made it and Desktop didn't save its host.